**Q: `WebSearchToolResultBlock` vs `WebSearchResultBlock`: what's the difference? The names are nearly identical.**

One is the container and the other is a single entry. Both appear in Claude API responses when Claude uses the built-in web search tool (type `web_search_20250305`). `WebSearchToolResultBlock` contains the search results. Each `WebSearchResultBlock` is one individual result, with a title and a URL. Because a single search returns multiple results, you will see several of the individual blocks for one search. To list the pages Claude found, read the title and URL from each `WebSearchResultBlock`. Using the tool at all requires your organization to enable Web Search at https://platform.claude.com/settings/capabilities.